**Q: Any Managed Agents setup at all that escapes the "not eligible for ZDR" rule?**

One is listed: self-hosted Managed Agents under Legacy ZDR. Both parts of that phrase matter, as the exception describes Managed Agents that are self-hosted and under Legacy ZDR. Outside it, Claude Managed Agents (in beta) is not eligible for zero data retention (ZDR), and that includes workflow runs, which are executions of programs that an agent writes to run many other agents. Sessions are stateful resources, and their transcripts persist until you delete them. The exception concerns ZDR alone; Managed Agents is also not eligible for HIPAA, where no exception is listed.